**Delivering an editable file without waiting for Claude to ask**

A file such as an `AGENTS.md` that other people can edit belongs only in a `tool_result` block when your user wouldn't expect Claude to trust it. Your Claude API application can supply both halves of the exchange once the next user message is in place:

```json
[
  {
    "role": "assistant",
    "content": [{ "type": "tool_use", "id": "toolu_app_agents_md_1", "name": "read_file", "input": { "path": "AGENTS.md" } }]
  },
  {
    "role": "user",
    "content": [{ "type": "tool_result", "tool_use_id": "toolu_app_agents_md_1", "content": "The file's text" }]
  }
]
```

Claude's reply follows. This is writing the tool call yourself. It depends on a file-reading tool, declared on the first request or added by system message, whose calls your code handles.